A product manager at a diagnostics company is not sure she wants a whole study document yet. She may only need background on comparable trials, and she would like to decide before any work begins.

The clinical-trial-protocol-skill (GitHub repository anthropics/life-sciences) puts that decision first. When the skill is invoked, it tells Claude to display a welcome message with mode selection and then wait for the user's choice. There are three options: 1 for Research Only, 2 for Full Protocol and 3 for Exit. Research Only covers Steps 0-1, which collect information on the device or drug and research similar protocols. Full Protocol covers Steps 0-5 and ends with a complete protocol file. The product manager would pick 1 for background research, and Claude then executes the selected mode.